# Worked example: two reporting requests for one Claude for M365 deployment

A company on an Enterprise plan has rolled out Claude for M365, so its staff use Claude in Excel, PowerPoint, Word, and Outlook. Everyone signs in with a Claude account directly, and no third-party platform such as a cloud provider or an LLM gateway sits in the request path. The administrator notes this first, because both tools used below apply only under that kind of sign-in.

**The analytics team's request.** This team maintains a business intelligence (BI) pipeline and wants add-in usage to appear in its existing reports. The administrator points them to the Claude Enterprise Analytics API, which lets an organization pull Claude for M365 usage into its own BI or reporting pipeline. The team consults the Claude Enterprise Analytics API reference guide for endpoints and request shapes.

**The finance team's request.** Finance wants to bill the cost back to departments, a process called chargeback, and to reconcile it with the company's accounts. For this the administrator opens the usage analytics dashboard in the admin console and downloads a CSV export. Such exports are available for Team and Enterprise plan usage. The file fits both finance tasks because it breaks spend down by seat and by surface, the place where Claude was used.

**Outcome.** The API supplies usage aggregates to the reporting pipeline, and the CSV export supplies finance with per-seat and per-surface spend. If the company had connected through Amazon Bedrock, Google Cloud Vertex AI, Microsoft Foundry, or an LLM gateway, neither tool would have been the place to track this usage or spend.